A platform lead at a logistics company runs Claude Code for teams spread across Bedrock and Vertex. She keeps posting reminders in chat asking developers not to choose the highest effort level for routine edits, and the reminders are often missed.

Claude Code has a setting that replaces the reminders. Version 2.1.267, released September 9, 2026, added `maxEffortLevel`, which caps the effort level on every provider, including Bedrock, Vertex and Foundry. The setting can go in two places: at the top level of the settings, or per model under `modelSettings` when she wants a different ceiling for each model. It works as an upper limit only, so developers can still pick a lower level than the cap. Running `claude --version` on a machine shows whether it has 2.1.267 or later.